**Prerequisites for a gap-free MCP tunnel change on Docker Compose?**

*Claude Enterprise, single host. What do I check first?*

The no-gap method runs a second Compose project beside the first one, and it needs all four of these to be true:

1. The tunnel is below its tunnel client limit.
2. The only services in `docker-compose.yaml` are among `setup`, `mcp-proxy` and `tunnel-client`.
3. That file has no `name`, `networks`, `ports`, `container_name` or named volume.
4. Your MCP servers don't use the first project's Docker network.

Three out of four isn't enough. If any condition fails, deploy the change the standard way, by creating the proxy and tunnel client containers again in the existing project. With that method, the host takes no new requests until open calls end and the new tunnel client connects.